In staging, an insurance-quote explainer works until the developer tags requests with the brokerage they come from. Every tagged call to Claude in Microsoft Foundry then fails with a `400`. The deployment is hosted on Anthropic, and the tag is a user profile ID, created in the company's Claude API organization to attribute requests to an end customer:

```
anthropic-user-profile-id: uprof_011CZkZCu8hGbp5mYRQgUmz9
```

The header is the correct place for the ID, but only once the organization that holds the Foundry resource is linked to the organization that creates the profiles. Before that, a request carrying the ID of a profile from the Claude API organization returns a `400`. The developer keeps the tagging switched off until the Anthropic account team confirms the link, then enables it. For a deployment hosted on Azure, the account team should be contacted before IDs are sent.